**Runbook in time order: Entra ID tokens for a model gateway**

Sequence matters when a self-hosted Claude Managed Agents server sends Microsoft Entra ID tokens to a model gateway that checks them against its own app registration. The work falls into three periods.

**While editing the settings file.** With `inference.provider` set to `gateway`, swap the `credentials` block for this one:

```yaml
inference:
  credentials:
    supplier: azure
    azure: { scope: "api://11111111-2222-3333-4444-555555555555/.default" }
```

Build `scope` from the application ID URI, or the application ID, of the gateway's app registration, and append `/.default`. Confirm that the value refers to that registration and nothing else. A token issued for some other resource would let the gateway's operator act as the server at that resource.

**Before the server starts.** Find out whether the registration requires an app role. If it does, assign the role now to the server's own Azure identity, which is the identity that the token is issued to. Assigning it after startup has no effect until the server obtains its next token.

**After the restart.** Open the server log and look for `upstream credential resolved`. For Amazon Bedrock the full line reads `level=INFO msg="upstream credential resolved" provider=bedrock`. It reports that a credential for the provider was found. It's no evidence that your account has a model enabled, because a missing model appears only as a `session.error` on the first turn that uses it.

The last step is a real turn. Run one through the gateway under the same identity that your servers will use, and rely on the `azure` supplier only after that test.